No row in Anthropic's eligibility file matches a publisher that uses a journal-manuscript formatting tool. The publisher does, however, meet criteria that Anthropic approved in writing for the tool's maker. The developer's marking script demands a list ID and has none to give.

Claude Platform has a second value for this case. To mark an end customer as eligible for zero data retention (ZDR) under criteria approved in writing, the company updates the user profile with `POST /v1/user_profiles/{id}` and sets `efs_edc_20261119` in `policy_attestations` to `{"type": "policy"}`. With the Python SDK and the required beta:

```python
import anthropic

client = anthropic.Anthropic()

profile = client.beta.user_profiles.update(
    "uprof_011CZkZCu8hGbp5mYRQgUmz9",
    policy_attestations={"efs_edc_20261119": {"type": "policy"}},
    betas=["platform-efs-attestation-2026-11-05"],
)
```

The profile ID is a sample to replace. Not every organization can send this value: one that has to name a list version gets a `400` error.